Before a planned rollback, the platform lead of a ski-resort booking system asks what can go wrong when the old self-hosted Claude Managed Agents server comes back on Kubernetes after the database restore. The step uses this command:

```bash
helm upgrade cma-server kubernetes/server/chart --namespace cma-server -f cma-server-values.yaml --wait
```

Two traps are known. The first affects deployments that use autoscaling. The restore stops the servers before the database swap, and the usual `helm upgrade` doesn't start stopped servers in that setup. The two steps documented for autoscaled servers start them.

The second is a command that fails even though the servers are ready. In that case, check the environment key of the dispatcher, the component that manages sandboxes. Its key might be newer than the backup, and keys created after the backup are gone from the restored database.